Interleaved thinking launched in beta on the Claude API on May 22, 2025. The feature enabled Claude to think in between tool calls. At that launch, a developer turned it on by sending this beta header value with the request:

```
interleaved-thinking-2025-05-14
```

The date inside the header value, May 14, is different from the launch date of May 22.